Uploading a video creative, browsing TV inventory, searching locations, and building or editing campaigns and strategies are all steps in running streaming TV ads that can be done through Claude. A user can also have Claude fetch answers from the Vibe help center. These abilities sit alongside reporting and audience targeting, and they come from connecting Vibe.co, the self-serve streaming TV platform on the Claude marketplace.